# Worked example: adding a sample script to the Anthropic SDK for PHP

Suppose a developer wants to add a short sample script to anthropics/anthropic-sdk-php, the GitHub repository of the Anthropic SDK for PHP. She begins by setting up her copy of the repository. Because the project uses Composer for dependency management, she runs `composer install`. Running the bootstrap script, `./scripts/bootstrap`, would have been the other option.

Next she chooses a location. A code generator produces most of the SDK, but it leaves the `examples/` directory alone, so she is free to add a file there or edit an existing one. Her script starts from the README's getting-started code:

```php
<?php

use Anthropic\Client;
use Anthropic\Messages\Model;

$client = new Client(
  apiKey: getenv('ANTHROPIC_API_KEY') ?: 'my-anthropic-api-key'
);

$message = $client->messages->create(
  maxTokens: 1024,
  messages: [['role' => 'user', 'content' => 'Hello, Claude']],
  model: Model::CLAUDE_OPUS_5_6,
);

var_dump($message->content);
```

With the file written, she turns to the repository's code checks. The project relies on PHP CS Fixer as its formatter and on PHPStan for static analysis, which examines code without running it. She formats with `./scripts/format` and lints with `./scripts/lint`.

While working, she also notices a sentence in the SDK's documentation that she would like reworded. That documentation is hosted at platform.claude.com/docs/en/api/sdks/php, and CONTRIBUTING.md directs anyone with a suggested documentation change to open an issue, so she opens one describing the wording she proposes.